Valuation in the initiating-coverage skill takes place in Task 3, but its inputs are assembled one task earlier. During financial modeling, Claude is told to set up a tab with five estimate columns, 2025E to 2029E in the template, holding the figures prepared for the valuation. That tab is called DCF Inputs (DCF meaning discounted cash flow), and building it is Step 7 of Task 2. The skill lives in the equity-research plugin of Anthropic's anthropics/financial-services repository on GitHub.